Expect some retries when Claude automates a spreadsheet on a desktop, since complex operations might take more than one attempt. For the basic step of selecting one cell rather than its neighbors, the computer use tool works best with finer control over the mouse plus modifier-key combinations. The actions that supply this fine-grained mouse control are `left_mouse_down` and `left_mouse_up`.